The Post-hoc Analyzer agent of the skill-creator plugin is instructed, in its second step, to read both skills that took part in a blind comparison. For the winner and for the loser, it reads `SKILL.md` and the key files referenced there. It then identifies structural differences in four areas: how clear and specific the instructions are, the patterns of script and tool usage, example coverage, and edge case handling.